**Porting refusal handling to Google's managed offering**

A car-repair estimator works on the Claude API and is being ported to Claude Models on Google Cloud (Google managed), still on claude-opus-5. Two assumptions in its refusal handling don't carry over, and both apply equally to Amazon Bedrock.

The first concerns the header. The estimator sends `server-side-fallback-2026-07-01`, and these two platforms answer that beta with a 400 error. Fallback credit itself is available on both in beta, so a different qualifying value, such as `fallback-credit-2026-07-01`, makes a refusal carry `stop_details.fallback_credit_token`.

The second concerns who may redeem the token on the retry. The code was organized around workspaces, which neither platform has. There the token is bound to the caller identity instead, so a retry worker has to call with the identity that made the refused request.